**I've been out for a few days and our migration channel is a wall of messages. What's the quickest way to find out where things stand?**

Ask Claude Tag for a one-time status update in the project's Slack channel:

```text
@Claude where are we on the migration? What's blocked and on whom?
```

Claude pulls the status scattered across days of channel scroll into one digest, a single summary posted in the thread under your message. It covers what moved, what's blocked, and on whom. Claude builds it from the channel history plus any trackers connected to the channel, such as Linear, Jira, or Asana. With no issue tracker connected, the digest draws from channel history only.